The next-steps decision tree is the set of follow-up options that closes the subpoena-triage skill in the litigation-legal plugin of Anthropic's claude-for-legal repository. It has five default branches:

1. draft the X
2. escalate
3. get more facts
4. watch and wait
5. something else

The skill describes these defaults as "a starting point, not a lock-in", and it directs Claude to customize the options to the triage that was just produced.